An engineering manager is drafting stages for an agent that builds full-stack apps. One of her stages lumps infrastructure and backend together, and she asks how to break it up so that the frontend ends up with a real address to call.

Anthropic's archived riv2025-long-horizon-coding-agent-demo faced this with its old "Phase 2: Infrastructure + Backend". Commit `3744400` split it in two. In Phase 2a the agent writes the CDK infrastructure code plus stub handlers, then commits and pushes. In Phase 2b it polls SSM deploy-state, the record of deployment status, until it shows succeeded, and only then implements the full handlers. Phase 3 wires `VITE_API_URL` by reading the API URL from SSM deploy-state and creating `frontend/.env`. The project's CLAUDE.md explains the reason: earlier runs (issues #17 and #22) never waited for deployment and left that variable unset.